Guaranteed retrieval is possible in a Claude Messages API application that gets its citable `search_result` blocks from a custom tool. The request names the search tool, here `search_knowledge_base`, as the one that must be called, and the lookup then happens on every such request. With the Anthropic Python SDK and a model such as claude-opus-5, the tool is listed in `tools` and forced through the `tool_choice` argument of `client.messages.create`:

```python
tool_choice={
    "type": "tool",
    "name": "search_knowledge_base",
    "disable_parallel_tool_use": True,
}
```